A team lead called Samuel is asked three questions about a new hire's invitation: which address it names, what level of access it lists, and where it currently stands. He has only the invitation's ID.

Get Invite in the Claude API, a beta organization endpoint at `GET /v1/organizations/invites/{invite_id}`, returns fields for each of these. The example response shows them like this, excerpted:

```json
{
  "email": "user@example.com",
  "rbac_group_ids": [
    "string"
  ],
  "role": "admin",
  "status": "pending"
}
```

In that example, `email` holds an address, `role` is `"admin"` and `status` is `"pending"`. The `rbac_group_ids` field is an array of strings, so Samuel's code should read it as a list. The values `"admin"` and `"pending"` come from the example, and he reads the actual ones from his own response.